For a bot that clicks through large-button screens in a gym's desktop check-in program, close-up views are unnecessary, and the developer hasn't written code to produce magnified images. His stopgap is a line in the prompt asking Claude never to request one.

The computer toolset on the Claude API (`computer_toolset_20260801`), the current form of computer use, has a setting for this. The toolset bundles 17 member tools, which are the individual actions such as `screenshot`, `left_click`, `type` and `zoom`. All 17 are on by default, and that includes `zoom`. An optional `configs` map, keyed by member name, turns members off:

```json
{
  "type": "computer_toolset_20260801",
  "configs": {"zoom": {"enabled": false}}
}
```

With this entry in `tools`, `zoom` is disabled and the other 16 members stay on. Leaving out `configs` keeps every member enabled.